**I run ad campaigns for our brand and I'm new to Claude plugins. What does the Helium 10 one offer on the advertising side?**

The Helium 10 plugin for Claude lists five tools with ads in their names: `execute_ads_query`, `get_ads_query_list`, `get_ads_query_materials`, `get_ads_query_platforms` and `get_ads_query_schema`. Four of them share the prefix `get_ads_query_`, and the remaining one, `execute_ads_query`, is the only ads tool whose name begins with "execute". Ads is one of the three areas that the marketplace listing says the plugin covers, next to Research and Commerce, and analyzing campaign performance is among its stated uses. The listing doesn't describe each tool's inputs. You will need an active Helium 10 Diamond plan, since lower tiers are not supported.